Working through large volumes of documents and data quickly and carefully, while staying grounded in a firm's own data, documents, and knowledge, is the benefit that one Claude Marketplace listing claims for financial services teams. The listing attributes that ability to Claude, which powers the platform's analysis. The platform described is Hebbia, used in banking, investing, and advisory.